``Workspace `<uuid>` not found.`` is the message of a 404 `not_found_error` that the Claude API returns when the `anthropic-workspace-id` header names a workspace outside the API key's reach. The message identifies the workspace by its UUID, not by its `wrkspc_` ID. Possible causes include a workspace that doesn't exist and a key that works only in another workspace. For a key scoped to the organization, it can also mean that the key's owner can't access the workspace.